**My response hit `max_tokens` and `content` came back empty. Is that a bug?**

*I turned on Resumable Messages in the Claude API and expected the truncated text to sit in `content`. Instead there's nothing in it.*

That result is expected. Under Resumable Messages (beta, header `resumption-2026-10-08`), a response that stops at `max_tokens` or at the server timeout puts only finished blocks in `content`. If the stop came before any block completed, `content` is empty.

In a non-streaming response, the partly written block appears in a separate, informational list named `incomplete_content`. For example, if one block finished and the next was cut off, `content` has just the finished one. To see whether you can continue the turn, check that `stop_details.resumption` has the type `available`.